**Q: The Zoom Meeting SDK handed me back error code 0. That's some kind of generic failure, right?**

Probably not. The Meeting SDK troubleshooting guide in the partner-built Zoom plugin, part of Anthropic's `knowledge-work-plugins` repository, notes that error code 0 often means success. Its example is this enum value:

```
SDKERR_SUCCESS = 0
```

The guide says "often", not "always", so its advice is to check the SDK's enum values, the named constants behind the numeric codes, before deciding what a 0 means. The note appears alongside the guide's list of failed meeting joins, where a 0 could be misread as the reason the join went wrong.